# Review notes on a SCIM rollout plan for Claude Enterprise

The plan under review enables SCIM directory sync, which provisions and removes Claude members from Identity Provider (IdP) assignments, together with group mappings, which assign roles by IdP group. Three of its steps need changes.

**Plan step: "Save the mappings now and fill the groups over the following week."**
Reverse the order. All users who need access must be in the appropriate groups before the group mappings configuration is saved. They should already be assigned to the Anthropic application in the IdP, since that was done when single sign-on (SSO) was enabled. The closing steps are to verify that every necessary group is mapped to the right role and seat type, and only then to click "Save changes."

**Plan step: "Leave the two Owners and three Admins out of the groups, since privileged accounts are protected."**
They are not protected. Only the single Primary Owner is exempt from SCIM reconciliation. Each Owner and Admin needs membership in a group mapped to a role, or that person will be removed once SCIM group mappings are enabled. Add all five to mapped groups.

**Plan step: "The Primary Owner is exempt, so that account doesn't need to use SSO."**
This mixes up two controls. SCIM skips the Primary Owner, but SSO sign-in enforcement makes no such exception. Enforcement follows the email domain, and this Primary Owner's address is on the enforced domain, so the account must authenticate through SSO.